**Decision record: where our Claude SDK diagnostics go**

**Context.** Our ticket-summarizing backend calls the Claude API with the Anthropic TypeScript SDK. The rest of the backend logs with pino, and we want SDK activity in the same stream. We also want each Claude request visible in our observability platform.

**Options considered.** The SDK's `logger` client option works with most logging libraries. Pino, winston, bunyan, consola, signale and @std/log are all supported, so compatibility didn't narrow the field. The libraries do differ in one respect: whether headers and bodies show up in the output is up to the logger.

**Decision 1: a named pino child logger.**

```typescript
import pino from "pino";

const logger = pino({ level: "debug" });

const client = new Anthropic({
  logger: logger.child({ name: "Anthropic" }),
  logLevel: "debug"
});
```

The word `debug` appears twice on purpose. A message must pass the SDK's `logLevel` to reach pino, and must then pass pino's level to be written. Leaving pino at its default of `"info"` would hide the debug lines even with `logLevel: "debug"` set. Anyone investigating missing output should inspect both values.

**Decision 2: OpenTelemetry for per-request visibility.** The backend registers an OpenTelemetry tracer provider. With a provider registered, the SDK emits one span per request sent, and we export those spans to the observability platform.

**Consequences.** Pino writes just the message text from the SDK, so our logs won't contain request or response headers and bodies. We won't build parsers or alerts on these lines, since SDK log messages are meant for debugging and their format and content may change between releases.